**Failing a job on MCP tool latency, errors or regression**

To stop a pipeline when an MCP tool is too slow, too error-prone or worse than a saved run, a load test has to return a failing exit code. The MCP Inspector CLI uses `10` for this, after printing the `--load` summary. Latency limits are `--load-max-p50`, `--load-max-p95` and `--load-max-p99`; errors use `--load-max-error-rate`; throughput uses `--load-min-throughput`. Comparison with a saved run takes `--load-baseline` plus `--load-max-regression`. This example, with `<server>` standing for the target server, caps p99:

```bash
mcp-inspector --cli <server> --method tools/call --tool-name get_weather --load --load-requests 200 --load-max-p99 500
```